### Approval sent, but no tool output ever appears

**Problem:** In Claude Managed Agents (TypeScript), my custom tool call had `evaluated_permission: "ask"`. I replied with an allow confirmation and believed that the platform would take over from there. What did I miss?

**Fix:** The second event. A confirmation grants permission and contains no output; your client is still the one that runs a custom tool. Send `user.tool_confirmation` with `result: "allow"` first, then run the tool and send `user.custom_tool_result`. In this snippet `event` is the `agent.custom_tool_use` event and `callTool` is your own function:

```typescript
await client.beta.sessions.events.send(session.id, {
  events: [{ type: "user.tool_confirmation", tool_use_id: event.id, result: "allow" }],
});
await client.beta.sessions.events.send(session.id, {
  events: [{
    type: "user.custom_tool_result",
    custom_tool_use_id: event.id,
    content: [{ type: "text", text: await callTool(event.name, event.input) }],
  }],
});
```